Create Plugin Version, in the Claude Plugins API for Claude Enterprise organizations, makes the uploaded version the one served to members, with one exception: if the Plugin's served version has been pinned, the new upload does not take its place. The response to `POST /v1/organizations/plugins/{plugin_id}/versions` is the stored version alone. To learn which version the Plugin actually serves after the upload, read the Plugin back.